**I'm matching some slides to the Modern Minimalist theme from Anthropic's theme-factory skill. I'm pretty sure the main dark color is pure black and the light gray is for accents. Have I got that right?**

Not quite, on either point. Modern Minimalist has four colors, and pure black isn't among them. The primary dark color is Charcoal, `#36454f`. Accents use Slate Gray, `#708090`, which is the palette's medium gray. Light Gray, `#d3d3d3`, has a different job: it is assigned to backgrounds and dividers. The fourth color is White, `#ffffff`, which the theme uses for text and clean backgrounds. For your slides, replace black with Charcoal and move the accents to Slate Gray.